**Text Embeddings: Definition, Uses and Provider**

A text embedding is a numerical representation of a string, written as a vector of floating point numbers. That is the definition in the embeddings guide in Anthropic's Claude Cookbooks repository (`third_party/VoyageAI/how_to_create_embeddings.md`). Once two pieces of text have become vectors, the distance between them can be measured, and cosine similarity is the popular choice for doing so. A smaller distance predicts that the two texts are more closely related.

This measurement supports a range of applications. Strings can be compared with one another for similarity, or they can be clustered according to how far apart they sit. The guide names three uses that follow: search, which is popular in RAG architectures, recommendations, and anomaly detection.

Anthropic does not offer an embedding model of its own. The guide explains that the company has partnered with Voyage AI as its preferred provider for text embeddings, so the examples use Voyage's tools. A short Python program shows what an embedding looks like in practice:

```python
import voyageai

vo = voyageai.Client()
texts = ["Sample text 1", "Sample text 2"]

result = vo.embed(texts, model="voyage-2", input_type="document")
print(result.embeddings[0])
print(result.embeddings[1])
```

Two strings go in, so `result.embeddings` comes back as a list of two vectors. With the `voyage-2` model, each vector holds 1024 floating-point numbers. The printed output begins `[0.02012746, 0.01957859, ...]` for "Sample text 1" and `[0.01429677, 0.03077182, ...]` for "Sample text 2".